**Will it fit in a planning period?**

A middle school science teacher has agreed to present on AI at the next faculty meeting. He has one 45-minute free period tomorrow and wants to spend it on the lesson about slides and presenter guidance, provided it fits.

The lesson he wants is "Deck and facilitator guide" in the Claude Academy course "AI Fluency for pK-12 Train the Trainer" (pK-12 means pre-kindergarten through grade 12). A deck is a set of slides, and a facilitator is the person leading a session. Claude Academy lists the lesson at 30 minutes, so by that figure it fits his free period with 15 minutes left.

On academy.claude.com it appears as lesson 3 of 4. It follows "How to use the kit" and precedes "Learner workbook", the final lesson. The 30 minutes apply to this one lesson, not to the whole course.